In the seven seconds a caller spends in the menu, agents piece together what has probably gone wrong so that the person answering can begin with it. The agents run on Amazon Bedrock and are built mainly on Claude Haiku and Claude Sonnet. Callers are already logged in, because they place the call from the bank's app over a voice service built on Amazon Connect. The South African bank Capitec calls this system Capitec Pulse.